An open-source note-taking plugin turns whiteboard photos into typed meeting notes. Its users bring their own Claude access, and the maintainer needs one route that works wherever they have it.

The Messages API is that route. It supports Claude vision for all models on seven platforms:

- Claude API
- Claude Platform on AWS
- Claude Models on Google Cloud (Anthropic managed)
- Amazon Bedrock
- Amazon Bedrock (bedrock-runtime)
- Claude Models on Google Cloud (Google managed)
- Microsoft Foundry

Three of them are stricter. Both Bedrock variants and the Google managed offering accept only base64 sources, where the encoded image is embedded in the request body, and they have lower request size limits. The plugin can always send whiteboard photos as base64 `image` blocks and keep requests small, which avoids depending on URL or Files API `file_id` sources that those three platforms lack.